A bakery owner is asked by Claude for a long number that identifies a competitor's Facebook page, and he has no idea where to find it.

The number is the numeric Facebook page ID, and it appears in Meta Ad Library. The QuickDesign skill has Claude give these steps:

1. Open https://www.facebook.com/ads/library/.
2. Search for the brand in the brand search field.
3. Click the brand to open its ad library page.
4. Copy the value of `view_all_page_id=` from the URL. For `?...&view_all_page_id=155577444523958`, the value is `155577444523958`.
5. Paste it back to Claude.

According to the skill, the lookup takes a user about 15 seconds, and it is the most reliable fallback when a page link can't be resolved. Claude then runs `quickdesign spy add <numeric-id>`, which skips the Playwright probe and goes straight to the Meta API to register the brand in QuickDesign's Spy Brands library.